Lena launches Claude Code with `--effort high` for a careful migration. Her project has a reviewer subagent that runs on a different model from the main conversation, and she assumed her choice covered it too.

It doesn't. The effort level, which trades token spend against capability, carries over from the session only under one condition. A subagent or teammate with no other level set runs at the level picked in the session, or passed with `--effort`, when it uses the main conversation's model. On any other model, that level doesn't apply.

To choose the reviewer's level, Lena sets `effort` in the frontmatter of its markdown definition:

```yaml
effort: high
```

That value holds while the subagent runs, unless its invocation overrides it. `CLAUDE_CODE_EFFORT_LEVEL` takes precedence if set, and a `maxEffortLevel` or organization effort cap still limits the level.